**Odd one: a `claude_chat_updated` entry shows IP address 0.0.0.0 and user agent UNKNOWN. Did the data get lost somewhere in my pipeline?**

Look at `acted_through` on that entry. In the Claude Compliance API activity feed (`GET /v1/compliance/activities`), this field names the software known to have made the update on the actor's behalf. The value `claude_tool` means the chat was renamed through Claude's built-in tool for renaming chats. For such renames the actor is the chat's owner, and the IP address and user agent are placeholders, `0.0.0.0` and `UNKNOWN`, so nothing was lost. Be careful how you read the actor: `claude_tool` does not show whether the owner asked for the new name or approved it.